**Our build servers have no browser, and one team reaches Claude through Google Cloud. Does the `ant` CLI handle anything besides the browser login?**

It does. The browser-based OAuth flow that `ant auth login` opens against the Claude Console is only one way to authenticate Anthropic's command-line tool for the Claude API. The CLI also supports signing in on a host without a browser, which is the situation on your build servers. Other authentication options include Workload Identity Federation, an API key, and Google Cloud credentials. The Google Cloud credentials are for Claude Models on Google Cloud (Anthropic managed), so they fit your second team if that is the offering it uses.